On Tuesday, a board-game publisher's membership script worked with an API key. On Wednesday it got a 403 with `api_key_sensitive_actions_disabled`. The developer suspects that a Claude Console setting changed overnight and has been asking around in chat, but she wants a record instead of recollections.

The setting is **Allow API keys to perform sensitive actions**, the exception on the Security page that lets API keys make Admin API requests such as invitations and role changes. The Compliance API's Activity Feed records changes to it. She should look for `claude_organization_settings_updated` entries and pick out those containing an `api_key_sensitive_actions_enabled` update.

If the exception turns out to be off, the script can send an access token with the `org:admin` scope, with `ANTHROPIC_API_KEY` unset. Turning the exception back on would also let anyone holding a leaked key perform sensitive actions.